Revenue above $50B is the threshold at which a company's figures move from USD millions to billions with one decimal place; companies at or below that level stay in millions. Either way the column header carries the unit, as in "Revenue ($M)", leaving each cell as a comma-separated number without a dollar sign. This currency convention is set by the tear-sheet skill of the partner-built S&P Global plugin, in Anthropic's anthropics/financial-services repository.